Logs from a wedding-planning agent show the same error result again and again: `url_not_in_prior_context`. It appears whenever the agent tries to open caterers' menu pages, whose addresses sit in a PDF that the couple attached.

This result comes from the `web_fetch` tool in Claude Managed Agents and is returned to the agent. Since October 7, 2026, the tool has fetched only URLs that already appeared in the session in a qualifying place, such as user message text, a `web_search` result, or a page fetched earlier. An attached document does not qualify, so an address seen only in the PDF is refused.

The fix is on the application's side. The backend pulls the menu addresses out of the PDF and sends them in the text of a `user.message` event, which lets the agent fetch them.